**Q: We have several organizations under one parent in Claude Enterprise. I heard a Primary Owner's Compliance API key always sees all of them. Can we limit it?**

You can. Scope is chosen per key when the key is created, and a Primary Owner's role does not force a parent-wide key. A Primary Owner can create a key that covers every organization under the parent, or one scoped to a single organization, meaning one child of the parent. A key created by an Owner covers that Owner's organization only.

The Primary Owner is also the person who enables the Compliance API, Claude's record of conversation content and audit log events. Decide what each key should reach before creating it.